**Rejecting out-of-range values for a tool input**

An hour on a 24-hour clock should never fall below 0 or rise above 23. A developer using the MCP Python SDK can have the SDK reject values beyond that range and also show the range to Claude in the tool definition. Both effects come from adding a minimum and a maximum to the Pydantic `Field` that already holds the input's description, using `ge` for the minimum and `le` for the maximum:

```python
Field(ge=0, le=23, description="...")
```